**Q: Because everything in the Anthropic Python SDK is typed, I take it the library locks me into the documented API and nothing else. True?**

That's a misreading of what the types are for. The Anthropic Python SDK is typed to make the documented Claude API convenient to use, but the library still works when you need something undocumented. Three kinds of undocumented things are reachable:

- **Endpoints:** call HTTP verbs on the client, such as `client.get` and `client.post`.
- **Request parameters:** pass `extra_query`, `extra_body`, or `extra_headers`. These override documented parameters of the same name, so give them trusted input only.
- **Response properties:** read an extra field as an attribute, like `response.unknown_prop`, or get all extra fields as a dict from `response.model_extra`.